Sunniva, a site reliability engineer, went looking in her company's observability dashboards for the test output that Claude had pasted during a session. The OpenTelemetry data was arriving, but the output she wanted wasn't in it, and she suspected a broken pipeline.

The gap is expected. The OpenTelemetry export of Claude sessions leaves out prompts, responses, and tool output by default. The verification evidence from Claude's feedback loop, meaning the test output, build log, or screenshot diff it ran to check its work, is logged in the session transcript and in the pull request's check run.

If her organization's observability stack needs that evidence too, Claude Academy's AI-native SDLC playbook advises reviewing the content logging settings. Two warnings apply: those settings can capture sensitive data, and they can truncate long output.